The `modernize-verify` command in the Code Modernization plugin for Claude Code re-checks that modernized code behaves like the legacy system, and it names a next step for each reason a module is not fully proven. One kind of reason is a failure caused by the machine the check ran on. For that case, the step it gives is to run the test suite somewhere the tool works, meaning a terminal outside the sandbox or CI, and afterwards to run `modernize-verify` again.